Priya advises a software company on AI governance. While drafting an opinion with AI assistance, she asks herself who answers for the position it takes if the rules turn out to mean something different from what the draft assumed.

She is using Claude for Legal, Anthropic's collection of legal plugins in the anthropics/claude-for-legal repository, and its README addresses this question. It notes that "The law in many of these areas is unsettled and evolving." It then assigns responsibility: the attorney using the plugin, "not the plugin, and not Anthropic," is responsible for the legal positions taken in their work product. For Priya, the position in the opinion is hers. The README treats each output as a draft that a lawyer reviews and verifies before anyone relies on it.